**Why a subfolder's allow rules don't apply after trusting its parent**

Say you trusted a plain folder that isn't under git, then started an interactive Claude Code terminal session in one of its subfolders. The subfolder is treated as having a trusted parent, yet the allow rules and additional directories in its own `.claude/settings.json` aren't covered. If the subfolder is itself a git repository, such as a clone, the parent's trust doesn't reach it at all. Outside a repository, Claude Code ties workspace trust to the directory you launched it from.